**Checking whether a Claude Managed Agents outcome is done without holding a stream open**

My backend runs short jobs. Can I poll for the grader's verdict instead of listening live?

**Answer:** Yes, Claude Managed Agents (beta) supports both approaches for an outcome, the rubric-graded result a session works toward. You can watch the event stream for `span.outcome_evaluation_end`, or poll `GET /v1/sessions/{session_id}` and inspect `outcome_evaluations[].result`. With the Python SDK, given a `client` and an existing `session`:

```python
session = client.beta.sessions.retrieve(session.id)

for outcome in session.outcome_evaluations:
    print(f"{outcome.outcome_id}: {outcome.result}")
    # outc_01a...: satisfied
```

Before an evaluation completes, `result` reads `pending`, `running` or `evaluating`, so treat those three values as unfinished and poll again.